To keep long conversations small, Jonas's documentation-editing app drops old file contents from the context. Since he added that trimming, Claude's edits sometimes stop with `File has not been read yet`, even though the file was read earlier in the session.

The TypeScript Agent SDK has a `Query` method for this case, `seedReadState(path, mtime)`. It marks a file as already read so that a later Edit doesn't fail with that error. It is meant for the moment when the application has dropped an earlier `Read` result from the conversation context and Claude will edit that file next.

```typescript
await q.seedReadState("docs/guide.md", Math.floor(stat.mtimeMs));
```

In this call, `q` is the object returned by `query()` and `stat` holds the file's metadata from the time of the earlier read. If the file changed on disk after that time, Claude Code skips the mark. The method requires TypeScript SDK v0.2.83 or later.